A developer building a recipe-planning app is tired of hand-writing the loop that calls Claude, runs a pantry lookup, sends the result back and repeats. She wants an SDK helper to do it, and her team lead asks whether choosing a different model would get them a version of that helper that is past beta.

The helper is the tool runner in Anthropic's SDKs, which runs tools when Claude calls them, handles the request/response cycle and manages conversation state. Switching models does not change its status: the tool runner is in beta on every model. It is beta with `claude-opus-5-6`, with `claude-sonnet-5-6`, with `claude-haiku-5-5` and with every other supported model. The SDK path reflects this, since the Python entry point is `client.beta.messages.tool_runner(...)`. She can pick the model that suits the app and record the tool runner as a beta dependency in either case.